**A starting point for systematic prompt improvement**

Measuring and improving a prompt systematically requires some way to score its outputs, and an imperfect scorer can still get that work started. Having a separate AI model rate each output is one such method, with the warning that its ratings may not be fully consistent. The Claude with Amazon Bedrock course on Claude Academy calls this method a model grader.